**Encrypted Maven passwords inside the sandbox**

A Java developer stores his repository passwords in encrypted form in his Maven settings. He reasons that a sandboxed command on his Windows PC may see the file but cannot get at the passwords.

Under the profile read grant of the Anthropic Sandbox Runtime (srt) Windows alpha, which opens listed profile directories to sandboxed commands, encryption does not protect them. Along with `%USERPROFILE%\.m2\settings.xml`, the two master password files in that directory, `settings-security.xml` and `settings-security4.xml`, are readable by design. A sandboxed command can therefore decrypt the passwords stored in `settings.xml`. The feed configuration files are left readable on purpose, so that signing in to a private feed works inside the sandbox.

If he wants one of these files kept out of reach, he lists it in `credentials.files` or `filesystem.denyRead` for his own sessions, or excludes it from the grant for every session.